**Moving leftover live turns into an overnight batch**

An application collects the turns that paused during daytime calls to `/v1/messages` and plans to finish them at night in a Claude Message Batch. That plan is risky under the Resumable Messages beta, because a request that switches endpoints in the middle of a turn might be rejected. The reverse move, from a batch to a direct call, carries the same risk. The safe design continues every turn where it paused. The error code that a moved request might receive is `resumption_token_unusable`.